**Q: Can I export Claude in Chrome conversations only when somebody asks for them?**

I'd prefer to avoid running a recurring job against the Compliance API. The data will still be there later, won't it?

**A:** It might not be, so run the export on a regular schedule. Retention can remove conversations from the Compliance API before you export them. User deletion is the second risk: after a user deletes a remote session (a Cowork session that ran in the cloud) or a chat, the API no longer returns its message content.

Conversations from the Claude in Chrome browser extension can be local sessions, remote sessions, or chats. Have the scheduled job call the local session, remote session, and chat endpoints so that it covers every kind.